Claude Opus 4.6 accepts up to 1M tokens in its context window and can produce as many as 128K output tokens. Large outputs come with a condition: they require streaming. This older Opus model on the Claude API supports adaptive thinking, and adaptive is the recommended thinking mode for it.